A team that reviews code somewhere other than github.com could redirect Claude Code's footer PR badge to its own review URL beginning with release 2.1.119, dated April 23, 2026; the setting for this was `prUrlTemplate`. Users who wanted the working directory left out of the logo shown at startup got an option in the same version, the `CLAUDE_CODE_HIDE_CWD` environment variable.